**Q: I got `rbac_group_order_limit_exceeded` from the Claude Code Managed Settings API. My guess is that the group order is full and I have to delete some other group's settings. Am I reading that right?**

You are. This HTTP 400 error from the beta API means the RBAC Group order already has the most groups allowed, and the fix is to delete another group's settings first. Deleting helps because the delete call also removes that group from `rbac_group_order`:

```
DELETE /v1/organizations/claude_code/managed_settings/rbac_groups/{rbac_group_id}
```

To pick a group, `GET /v1/organizations/claude_code/managed_settings/rbac_groups` lists the groups that have Claude Code managed settings, highest precedence first. The error's `details` object has the type `BetaRBACGroupOrderLimitExceededErrorDetails`.